**Delivering a finished async job while Claude's code is waiting**

Your test run, started earlier as an async call, completes at the moment Claude's code is waiting on a different tool. There's no need to queue the test outcome for a separate request to the Claude Messages API. Put it in the `user` message that answers the code's call. The code's own call still needs a final result, since calls from programmatic tool calling can't be async, and the message can hold only `tool_result` blocks while the code run is unfinished. The block carrying the test outcome is what async tools call a late result.